A freelance translator uses Claude on the Free plan and wants it beside his Outlook inbox to help with client mail. A friend at a large company says she uses Claude inside Outlook without ever having made a Claude account, and he wonders why his situation would be different.

Both are talking about Claude for Outlook, the add-in that puts Claude in the Outlook inbox and calendar. It is generally available on the Pro, Max, Team, and Enterprise plans and is not available on the Free plan, so his Free account does not include it, while a Pro plan would. His friend's case fits the other route: Claude for Outlook is also generally available when you connect through a third-party platform, and with that connection you can use the add-in without a Claude account.